Slide decks are the main output of a sales-training tool built on Claude. After attaching each generated pptx file to its eval trace, the developer expected to flip through slides in the report, and he also wonders what happens to the few very large files.

The claude-api skill's full eval viewer (`build-report.mjs`) has built-in displays for `image`, `svg`, `html`, `pdf`, `json` and `text` attachments. Anything else uses kind `file`, for example docx or pptx, and appears as a download chip, so the decks have to be downloaded and opened separately. Size decides how an attachment is stored: paths under roughly 2 MB are inlined into `report.html`, while larger ones stay as download links. With the lite report there are no chips or previews, only a link to the trace file from which the referenced paths are opened.